**Two-person team, no time for a model upgrade right now. Now that Claude Fable 5.2 exists, are we forced off Claude Fable 5.1 immediately?**

You can stay for now. Claude Fable 5.1 (`claude-fable-5-1`) has the status "Active (legacy)": it is still available, even though it is no longer the current Fable model. It was released on September 1, 2026, and its retirement will come no sooner than September 1, 2027. Read that date as the earliest possible retirement, one year after release, and plan your upgrade window around it.

Anthropic does suggest that you consider migrating to Claude Fable 5.2, the current Fable model, so put the move on your backlog. A migration guide covers what changes between the two versions.